**Q: Can you give me a concrete picture of a supervisor agent running a team of specialist agents?**

Anthropic's "Building Effective AI Agents" guide uses a hypothetical marketing agency. A client submits a campaign brief, and a marketing director agent acting as supervisor analyzes it and creates an execution plan mapping tasks to specialists. It then directs four agents: market research (audience, competitors, market opportunity), creative design (visual concepts and brand assets), copywriting (messaging and ad copy) and media planning (channels, budget allocation, timing). Once their work is in, the marketing director agent synthesizes the outputs, resolves any conflicts between the specialists' recommendations, and prepares the integrated campaign proposal. The final campaign goes to the client.